Something looks off to the developer of a genealogy research product: her longest-running agent, which produces enormous sessions, never appears in the daily findings, while a harmless-looking short session from another agent got flagged.

Both results are possible with risk detection in self-hosted Claude Managed Agents. Checks skip very large sessions, so silence about a huge session doesn't show that it was clean. The reviews are calls to Claude Haiku 5.5, which can be wrong in either direction: it can miss risky behavior, and it can flag a session by mistake. For the flagged session, she reads the finding, which shows what the agent did, the evidence, and a recommended fix. For the gaps, she can pair risk detection with permission policies, credential vaults, and the egress gateway.